# Checklist: preparing Claude Desktop for new users

Four changes in Claude Desktop v20.10192.0 (2026-12-29) let an administrator settle more of the setup through managed configuration before people first open the app.

- [ ] **Define managed projects.** The release added the `managedProjects` key, an array of objects. In JSON for local-file or bootstrap configuration it looks like this:

```json
{
  "workspace": {
    "managedProjects": [
      {
        "id": "<string>",
        "name": "<string>",
        "description": "<string>",
        "instructions": "<string>"
      }
    ]
  }
}
```

- [ ] **Decide on the first-start question.** With `disableFeatureDiscovery` set to `true`, this version also began skipping the question about a new user's role and the guided setup that comes after it. Don't set it to `true` if you want people to go through that setup.
- [ ] **Remove the Connect step for remote MCP servers.** Remote entries in `managedMcpServers` gained `oauth.autoConnect`, which is for Windows, and `oauth.enterpriseManaged`, which uses the organization's identity provider. Supply everything the chosen option needs, because an entry that lacks it isn't loaded.
- [ ] **Offer fast mode in Code.** An entry in `inferenceModels` could now set `supportsFastMode`. When one Claude model appears in several entries, every one of those entries needs the setting.

All four items date from v20.10192.0, so confirm that devices run that version or a later one before relying on them.